**A bash command and a request for advice in the same response**

Picture an executor model on the Claude API that asks your application to run a custom `run_bash` tool and, in the same turn, calls a stronger model through the beta advisor tool (`advisor_20260301`). The advice has not been produced yet, because the API is waiting on your command output. Once your follow-up request delivers the `tool_result` blocks, the outstanding consultation runs first. The stop reason that marks this state is `"tool_use"`, not the `"pause_turn"` value seen when no client tool is waiting.